A podcast tool written in Python turns transcripts into show notes. Its requirements file lists `anthropic[bedrock]`. The developer, now signed up for Claude Platform on AWS, is about to try overriding the old client's URL by hand.

Claude Platform on AWS, which Anthropic operates, has a platform-specific SDK client, currently in beta. In Python, the package becomes `anthropic[aws]` and the class is `AnthropicAWS`:

```python
from anthropic import AnthropicAWS

client = AnthropicAWS()
```

What this replaces depends on the Amazon Bedrock integration in use. Code on `bedrock-mantle` constructs `AnthropicBedrockMantle`. Code on `bedrock-runtime` uses `AnthropicBedrock` or the Bedrock SDK. Both Anthropic Bedrock clients come from `anthropic[bedrock]` in Python.

For the podcast tool, the client swap takes two edits: change the dependency to `anthropic[aws]`, and construct `AnthropicAWS()` where the old client was created. Model IDs also change, for example to `claude-haiku-4-5`.